**Q: Checking my reading of the commerce-agents design: the backend method makes the service call with our credential, and the model gets nothing but the result. Yes?**

Yes. In Claude Commerce Agents, each backend method calls the business's service server-side with the credential that the host holds for the session, and the model reads only the result. Ordering is handled in the same layer: when a flow's steps have a fixed order, the backend enforces that order.

Before implementing `StorefrontBackend` or `MerchantBackend`, read `docs/backends.md` in the anthropics/commerce-agents repository. It walks through identity and credentials, ordered flows, checkout, products with options, and figures that your platform cannot supply.